A recipe-sharing app is retiring its old outage channel in Slack, and the developer has placed both preparatory flags inside `settings`. One of them belongs elsewhere.

Removing a channel from Claude Tag (beta; Claude Enterprise organizations only) with Anthropic's Terraform provider takes two applies. For the first, `deletion_protection = false` sits at the resource's top level, and `enabled = false` goes in `settings`, because the API usually refuses a removal while Claude is on:

```hcl
resource "anthropic_beta_claude_tag_slack_channel" "incidents" {
  slack = {
    workspace_id = "T01ABCD2EFG"
    channel_id   = "C0123456789"
  }

  deletion_protection = false

  settings = {
    enabled = false
    # keep the channel's other settings here
  }
}
```

Under a restricted compliance configuration, removal works while Claude is on, so `enabled` stays unchanged. After `terraform apply` succeeds, the second apply follows deletion of the resource block, and that removal is irreversible.